The Differentiation Overview in the ELA plan of the `k12-lesson-differentiation` skill is one short paragraph of at most 3 sentences. It gives the approach, confirms that the text is shared across all tiers, and names the prerequisite and forward standards by code plus a short gist. Full standard text is never pasted there, since the target standard already appears verbatim in the header. The skill uses CCSS (Common Core State Standards) where the state uses CCSS or CCSS-aligned standards, draws on the state's vertical alignment when the state is known, and footnotes the CCSS code when it stands in as a proxy for a non-CCSS state.